Two models reason between tool calls only by way of a deprecated feature: Claude Opus 4.5 and Claude Haiku 4.5. For them, a Messages API request must use extended thinking, which is deprecated, and must also opt in to a beta, because extended thinking needs one for interleaved thinking (the name for this between-call reasoning). The beta header to send is `interleaved-thinking-2025-05-14`. Models with available status, such as Claude Opus 5.6 on the Claude API, get interleaved thinking as part of adaptive thinking instead.